The update that changes a Claude Managed Agents (beta) agent from `coordinator` to `multiagent_20261001` replaces the entire `multiagent` block, and each omitted setting falls back to its default. Without `subagents.predefined_agents`, the list is empty and the previously listed subagents are lost. Without `advisor`, the advisor model is disabled. Stored values survive omission only in later updates, after the agent already has the `multiagent_20261001` type.